If webhook notifications from Claude Managed Agents stop arriving, the endpoint may have been switched off. A redirect response, a hostname resolving to a non-public IP address, or a prolonged run of failed deliveries each has that effect. You can undo any of these in the Console, although whatever was emitted during the gap will not be sent afterward. The behavior is called auto-disable, and the endpoint's `disabled_reason` states which cause applied.